A contractor wiring up live lecture transcripts for a university can't tell which of two Zoom connections to open first. The RTMS (Real-Time Media Streams) bot example in the Zoom plugin, part of Anthropic's knowledge-work-plugins repository, settles the order in the `connect()` method of its `ResilientRTMSConnection` class. The signaling WebSocket, which performs the handshake, comes first. The media WebSocket, which carries the meeting streams, comes second and is given the signaling socket as an argument. Reconnection handlers are attached last, once both sockets exist.

```javascript
async connect() {
    try {
        this.signalingWs = await connectSignalingWithRetry(
            this.rtmsInfo.signalingUrl,
            this.rtmsInfo.sessionKey
        );

        this.mediaWs = await connectMediaWithRetry(
            this.rtmsInfo.mediaUrl,
            this.signalingWs
        );

        this.setupReconnectionHandlers();

    } catch (error) {
        console.error('[RTMS] Initial connection failed:', error);
        throw error;
    }
}
```

If either connection fails, the method logs the error and rethrows it, so the code that called `connect()` receives the failure.